**`/memory` in Claude Code**

`/memory` is the Claude Code command for seeing what memory Claude is using. Memory here refers to `CLAUDE.md` content, the markdown instructions that give Claude lasting context such as personal preferences and project conventions.

```
/memory
```

The same command also opens the file for direct editing in the middle of a session. A mid-session edit to `CLAUDE.md` is picked up when the file is opened this way or when `/compact` is run; otherwise it takes effect in the next session.